**Q: I've set up plenty of integrations, and granting full permissions saves time. Why does the build-connector skill bother with minimal access?**

Because of what write access can do. The build-connector skill in Anthropic's Small Business plugin says a connector with write access to the system of record can cause damage the owner has no way to reverse or even notice. It therefore tells Claude not to request full access merely because that is simpler than working out the minimum. The scope should be narrow and stated in plain terms before anything is created, as in the skill's example:

```
Read-only is enough for this — it only needs to see work orders. If you later
want it creating them, that's a separate change and I'd add approval gates.
```